**Q: Can I get zero data retention for Claude on Microsoft Foundry, and does it depend on which hosting option I pick?**

Legacy zero data retention (Legacy ZDR), one of the data handling arrangements that Anthropic offers, is available on Microsoft Foundry. The hosting option doesn't restrict it: you can have it under Hosted on Azure or under Hosted on Anthropic.

There are conditions, though. Legacy ZDR is for eligible customers, you have to request it, and the request is subject to Anthropic's approval. Send the request through either your Anthropic account team or your Microsoft seller. Until Anthropic has enabled it for your Azure subscription, Legacy ZDR is off for that subscription's Claude calls.